**dpa-review when no prior work exists**

The `dpa-review` skill in Anthropic's privacy-legal plugin covers the case where its scan of the outputs folder finds nothing, as happens with a new counterparty or a new processing activity. It tells Claude to say so explicitly in the Data Processing Agreement review, with wording such as "No prior triage or PIA on this counterparty in outputs folder" (PIA meaning privacy impact assessment). The statement is there so the reviewing attorney knows the check ran.